**Finding out which permissions an RBAC role has, from Go**

To see what a role-based access control (RBAC) role in an organization is permitted to do, a Go program reads the endpoint GET /v1/organizations/rbac_roles/{rbac_role_id}/permissions. Results arrive as a page of `anthropic.BetaRBACRolePermission` items, typed `*pagination.PageCursor[anthropic.BetaRBACRolePermission]`. In anthropic-sdk-go, Anthropic's Go SDK, the beta call that wraps this endpoint is `List` on `client.Beta.Organization.RBACRoles.Permissions`. Because `List` is the sole method there, this resource reads a role's permissions and offers nothing for adding or removing them.

```go
client.Beta.Organization.RBACRoles.Permissions.List(
    ctx context.Context,
    rbacRoleID string,
    query anthropic.BetaOrganizationRBACRolePermissionListParams,
) (*pagination.PageCursor[anthropic.BetaRBACRolePermission], error)
```